# Pull request description: move the C# reporting service to `Anthropic` 13.0.0

**What this does.** The service upgrades to the `Anthropic` package 13.0.0, the first C# release on API version `2026-10-21`. From this release on, keys travel as `Authorization: Bearer <key>` where they used to travel as `X-Api-Key: <key>`. The Claude API accepts either header, so calls that go straight to it need no credential change.

**Credentials checked.**

- `ApiKey` on `AnthropicClient` and on `ClientOptions`, and the `ANTHROPIC_API_KEY` variable: now bearer tokens.
- `ApiKey` in `AwsClientOptions` and `ANTHROPIC_AWS_API_KEY`: also bearer tokens, in the `Anthropic.Aws` release that depends on v13.
- `AnthropicFoundryApiKeyCredentials`: unchanged, still `x-api-key`.
- `ApiKey` in `MantleAwsClientOptions`: unchanged, because it was a bearer token before.

**The client behind the gateway.** One client talks to a gateway that reads `X-Api-Key` and that this team cannot modify, so it sets the header through `ExtraHeaders`:

```csharp
AnthropicClient client = new(
    new ClientOptions
    {
        ApiKey = null,
        AuthToken = null,
        ExtraHeaders = new Dictionary<string, string> { ["X-Api-Key"] = apiKey },
    }
);
```

Please leave both `null` assignments in place. They stop a credential found in `ANTHROPIC_API_KEY` or `ANTHROPIC_AUTH_TOKEN` from being sent alongside the header we set.

**Our own code.** A test stub looked for `X-Api-Key` on requests from the direct clients, and a log filter matched the same name. Both now look at `Authorization` for those clients. Any middleware that reads the old header needs the same edit, and a search of the repository found none.